**Guide or reference? Picking the right kind of Claude Platform page**

Some Claude Platform topics are documented in two kinds of page: a guide that explains how to work with the feature, and a reference that lists exact fields or names. Knowing which kind answers a question saves a search.

The Admin API, used for organization management, shows the split clearly. Its guide, `https://platform.claude.com/docs/en/manage-claude/admin-api.md`, explains authentication and how to use the API from an SDK or the CLI. Endpoint parameters, responses and pagination are in its reference, `https://platform.claude.com/docs/en/api/admin.md`.

OpenTelemetry API tracing follows a similar pattern:

| Question | Page to open |
| --- | --- |
| How is a destination added, and how are workspaces selected? | `https://platform.claude.com/docs/en/manage-claude/opentelemetry/api.md` |
| How does `traceparent` propagation work, and what are the delivery rules, limits and delivery errors? | The same API tracing page |
| Which fields does a telemetry destination request take, and which does the response return? | `https://platform.claude.com/docs/en/api/beta/organization/telemetry_destinations.md` |
| What is a span called, what are its parent and children, and which attributes does it carry? | `https://platform.claude.com/docs/en/api/opentelemetry/spans.md` |

A telemetry destination is the thing added to set up API tracing. Its reference is filed in the beta organization section of the API docs, as the `api/beta/organization` part of the URL shows, and it describes every request field along with the response fields. The span reference has a separate path under `api/opentelemetry`.